An IT administrator at an advisory firm keeps an inventory of every tool the staff add to Claude. For each one she records what it connects to and what it contains, and a banker has just asked her to log a financial data add-on.

The "What's included" list for the S&P Global plugin in the Claude Marketplace gives her four entries. One is a connector named Spglobal, which connects to kfinance.kensho.com, so that is the host she writes down. The other three are skills. The skill `earnings-preview-single` generates an equity research earnings preview for one company. The skill `funding-digest` generates a one-page PowerPoint slide on recent funding rounds and capital markets activity. The skill `tear-sheet` generates company tear sheets using S&P Capital IQ data. Her record therefore shows one connector and three skills.